A founder of a six-person software company, Kwame also acts as its admin. His code lives in GitLab, usage numbers are in Amplitude, customers pay through Stripe, and the site ships on Vercel. He would like Claude to help across all of it and wonders whether he has to work out each setup alone.

Claude Tag has a connection guide for every one of these: GitLab under code, Amplitude under product analytics, Stripe under billing, and Vercel under deployments. Kwame takes them one at a time. Each guide shows how to create the credential as a dedicated identity, what to paste into the connect form, and which **Allowed websites** URL to allow.

His own founder logins are the wrong accounts to connect. Everything a connected account can reach is available through Claude to all members of the channels where the connector applies.